An aquarium-supply shop's advice page has an optional "describe your tank" box. When shoppers leave it blank, the backend passes an empty list of opening messages, and the developer expects the Claude agent to start anyway. Nothing happens.

This is how Claude Managed Agents treats `initial_events`, the events sent at session creation. An empty list is equivalent to omitting the field. In both cases the session is registered in `idle`, the status in which the agent awaits input, and no work starts. The sandbox, where the agent's tools execute, is provisioned when the session first needs it.

The shop has two options. It can leave the session idle until the shopper types something and then send a `user.message`. Or it can place a default `user.message` in the list, since a non-empty array starts the agent loop and creates the session in `running`.